Prompt engineering for Claude addresses the success criteria that can be controlled through the prompt. Its reach has limits: not every success criterion is best met by changing the prompt, and not every failing eval (an empirical test against a success criterion) is best fixed that way. Anthropic's prompt engineering guide focuses on the criteria that prompting can control.